Before subscribing, an MCP client needs to know which events a server offers, which arguments a subscription accepts, what data will come back and how it can be delivered. An event type answers these with its `name`, its `inputSchema` for arguments, its `payloadSchema` for delivered data and its supported `delivery` modes. In the MCP Events extension (Beta), the client obtains these event types by calling `events/list`.